`onRawDataStatusChanged` is a callback on `IZoomSDKRendererDelegate` in the Zoom Meeting SDK for Windows. The SDK calls it when the renderer status changes and passes a `RawDataStatus` value such as `RawData_On` or `RawData_Off`. The screen share example in the partner-built Zoom plugin switches on that value and logs it:

```cpp
switch (status) {
    case RawData_On:
        std::cout << "[Share] Raw data: ON" << std::endl;
        break;
    case RawData_Off:
        std::cout << "[Share] Raw data: OFF" << std::endl;
        break;
    default:
        std::cout << "[Share] Raw data status: " << status << std::endl;
}
```